**Q: Which part of a Claude managed agent's config holds the list of permitted websites, and what will it accept?**

The list lives in the agent toolset, the agent's set of built-in tools. Its `configs` entries for `web_search` and `web_fetch` each take one of two lists: `allowed_domains` (the tool reaches only these hosts) or `blocked_domains` (the tool never reaches these hosts). Because each tool carries its own list, search and fetch can be restricted differently.

Three rules govern the contents. A list holds no more than 64 domains. Every domain must be ASCII. A domain on the `web_fetch` entry cannot contain a path, so `example.com` fits the rule and `example.com/help` does not. Domain restrictions in Managed Agents are in Beta and need the `managed-agents-2026-04-01` header.